**Mode indicator tokens in Claude Code themes**

`planMode`, `autoAccept`, `ide`, `fastMode` and `effortUltra` are Claude Code custom theme tokens for mode accents and indicators. `planMode` colors the plan mode accent and plan messages. `autoAccept` is the accept-edits mode accent. `ide` colors the IDE connection indicator, and `fastMode` colors the fast mode indicator. `effortUltra` colors the `ultracode` tag on the input box border while ultracode is on. Set them under `overrides` in a file in `~/.claude/themes/`:

```json
{
  "base": "dark",
  "overrides": {
    "planMode": "#38bdf8",
    "autoAccept": "#a78bfa",
    "effortUltra": "#f59e0b"
  }
}
```